Kwame maintains an internal tool for a property management office. Tenants send pictures of handwritten repair requests, some ending in .png, others in .jpg or .jpeg. His script labels every picture the same way, and he wants to know what the label should be.

When an image goes to Claude as a base64 image block through the Anthropic Python SDK, the block's `source` includes a `media_type` field naming the image format. In the Claude Cookbook transcription examples, that value follows the file: `"image/png"` for .png files, and `"image/jpeg"` for both .jpg and .jpeg files.

```python
png_block = {
    "type": "image",
    "source": {"type": "base64", "media_type": "image/png", "data": png_base64},
}
jpeg_block = {
    "type": "image",
    "source": {"type": "base64", "media_type": "image/jpeg", "data": jpg_base64},
}
```

The variables `png_base64` and `jpg_base64` hold each file's bytes encoded as base64 text. Kwame can choose between the two values according to each file's format.